System prompts are a core pattern of working with the Claude Messages API, the API that a program calls to send messages to Claude and get a reply. Multi-turn conversations have the same standing, and so do stop reasons. The Claude Platform guide titled "Using the Messages API" teaches these three along with other core patterns, which a developer will use in every Claude integration.